# Worked example: updating a Claude Code plugin whose install command changed

Dana maintains a project that uses `formatter@my-marketplace`, a command-source plugin, meaning its marketplace declares a command that installs it. The newest version changes that command, and Dana wants to accept exactly the command she has read.

`claude plugin update <plugin> [options]` brings a plugin to the latest version its marketplace offers. Dana starts with a machine-readable run:

```bash
claude plugin update formatter@my-marketplace --json
```

She omits `-s, --scope`, which takes `user`, `project`, `local`, or `managed`, so the scope is auto-detected. On versions before v2.1.281 the command used `user` instead.

With `--json`, the final line of stdout is a single JSON object in the same format as `claude plugin install --json`. `claude plugin enable` and `claude plugin disable` offer the same flag. Dana's run displayed the marketplace-declared command without running it, so the `failed` result carries a `shownCommand` object that includes the command and its `sha256`.

She now has two ways to accept:

* `-y, --yes` accepts the changed install command and skips the prompt. When stdin or stdout isn't a TTY (an interactive terminal), it is required unless `--accept-command` is passed.
* `--accept-command <sha256>` accepts the command whose hash `shownCommand` reported. It replaces `-y`, can't be combined with it, and needs Claude Code v2.1.271 or later.

Dana reviews the command and re-runs from her own terminal, because `--accept-command` has no effect inside a Claude Code session:

```bash
claude plugin update formatter@my-marketplace --accept-command <sha256>
```

The session she already has open doesn't load the new version yet. It loads in her next session, or once she runs `/reload-plugins` in the open one.